Code execution and file creation is the setting that individual Claude users on Free, Pro, Max, and Ultra plans must enable to use skills, which give Claude specialized knowledge and workflows. It is found in Settings > Capabilities, and in the updated Settings layout it is called Create and edit files. With it enabled, you toggle individual skills on or off as needed. From the skills list, users on these plans can also enable example skills and upload skills of their own.